**Q: We've set `MFG_BURDEN_RATE` in our environment, and a burden rate is also saved in our plant's rates file. My understanding is that Claude for Manufacturing goes with the variable. Correct?**

Correct. The plugin offers two routes for storing a commercial rate, environment variables and the plant's rates file. Environment variables are the stricter route and win whenever they are set. The value is available to the running session, and it is not a file in the repository.

The mechanism isn't special to rates. It is the same one that `.mcp.json` uses for a connector's settings, such as `${FUSION_MCP_PORT}`, and that a custom connector uses for its credentials, as in the Limble example in `custom-connector`.